A project manager has been talking with Claude on and off all morning about a launch schedule, a budget note and a hiring brief. Now, working in a slide deck on his Mac, he wants a quick look at which conversations he had lately, and his habit is to switch over to the main Claude window to check.

Quick entry in Claude Desktop, the text box that opens from any app on macOS 12 or later, gives him that view. He double-taps the Option key (the default shortcut, once enabled) and clicks "New chat" in the text box. That shows his five most recent conversations, so all three from this morning appear as long as they are among his last five. Claude Desktop has to be running for the shortcut to respond, but it can be in the background.